`after_id` and `before_id` are the pagination cursors of the Claude API's List Invites endpoint, `GET /v1/organizations/invites`. A cursor here is the ID of an object that marks a position in the list. With `after_id`, the response is the page of results immediately after that object. With `before_id`, it is the page immediately before that object. Both are optional strings.

```bash
curl "https://api.anthropic.com/v1/organizations/invites?after_id=invite_015gWxCN9Hfg2QhZwTK7Mdeu" \
    -H 'anthropic-version: 2026-10-21' \
    -H "Authorization: Bearer $ANTHROPIC_API_KEY"
```